An IT technician is scheduling laptop swaps for a finance office and plans to collect each old machine the moment its replacement is handed out. One accountant asks whether her Claude chats will follow her automatically.

They won't. In Claude Desktop connected to Claude for Government, moving to a new computer means exporting a zip file on the old machine and importing it on the new one, where the organization allows it. The move is a copy, not a sync, and her data stays on the old computer. The technician should let her keep the old laptop until she finishes the move. Both laptops need an up-to-date Claude Desktop and the same operating system. The zip file is not encrypted, so she keeps it private and deletes every copy when she no longer needs it.